**An assistant that stops asking the same questions**

Mei runs a small travel-planning service built on Claude Managed Agents. Returning customers complain that they have to repeat that they like window seats and small hotels. Her workaround is a spreadsheet of preferences that she pastes into each new conversation by hand.

A Memory store replaces the spreadsheet. Giving a Claude Managed Agent a Memory store lets it learn users' preferences and remember them across multiple interactions, not only within one conversation. The Claude Cookbook recipe "Build agents that remember your users", published in April 2026, shows how to set this up. Mei can follow it to give her travel agent a Memory store, so a preference a customer mentions while planning one trip can be remembered when that customer comes back to plan the next.